The pilot group described in Anthropic's guide "Scaling agentic coding across your organization" is the set of developers who start a Claude Code rollout, and two of its tasks concern supporting infrastructure. The group should establish a dedicated Slack or Teams channel for sharing best practices, troubleshooting issues and broader discussion. It should also build wrapper scripts to handle authentication for third-party tools, with AWS and GCP given as examples.